A Claude Code project is one ongoing conversation in which Claude coordinates a stream of related work. Two things set it apart: Claude starts and tracks the sessions instead of you, and every session begins from the same instructions. Parallelism is not by itself the purpose of a project, because several Claude Code features already let more than one session work at the same time. Projects are in public beta on Pro, Max, Ultra, Team, and Enterprise plans.